**New here: what exactly does the SDK hand my URL-checking function, and what does it want back?**

In the beta browser toolset (Python and TypeScript SDKs), that function is the URL policy. The SDK calls it before the `navigate` method of your driver, the class that operates the browser. It passes two arguments: the call's `BetaURLContext` and the URL exactly as Claude wrote it.

To allow the URL, return nothing. To refuse it, raise `ToolError` in Python or throw it in TypeScript. `navigate` then doesn't run, and Claude reads the error's message. This deliberately narrow Python illustration allows a single exact URL:

```python
from anthropic.tools import ToolError
from anthropic.tools.browser import BetaURLContext

def url_policy(context: BetaURLContext, url: str) -> None:
    if url != "https://example.com/":
        raise ToolError(f"blocked: {url}")
```

The policy checks only `navigate` URLs and isn't a network control.